Once a customer has read a priced proposal, there is no taking it back, and the owner's money, calendar and reputation are committed. An owner's remark that the draft looks good therefore does not count as permission to route it to DocuSign. Approval has to cover the specific action, after Claude has spelled out four things: who receives it, the total, how it is routed, and what fires when it is accepted. The proposal-builder skill in Anthropic's Small Business plugin lists this as "sending without explicit approval" in its gotchas file.